**Learning that a transcript was not saved**

When the disk is full or a disk quota is reached, the CLI may be unable to save the session transcript or `~/.claude.json`. How an app on the Claude Agent SDK for TypeScript hears about it depends on how the run ends. Since version 0.3.319, a run that finishes on an error result gets only a line on stderr. If the CLI exits 0, the app receives a system message after the last result. That message, introduced in 0.3.317, is `session_writes_lost`.